A board game rules assistant sends a long rulebook with every request and uses prompt caching on the Claude API. Its "space remaining" meter reads only `input_tokens`, so it shows conversations as nearly empty when they are not.

With prompt caching, the input count in a response's `usage` field is split across three fields: `input_tokens`, `cache_read_input_tokens`, and `cache_creation_input_tokens`. All three count toward the context window, the text Claude can reference while generating a response. Cached rulebook tokens still occupy that space. The meter should use the sum:

```
total input = input_tokens
            + cache_read_input_tokens
            + cache_creation_input_tokens
```

With example values of 500, 80,000, and 2,000, the input occupies 82,500 tokens of the window. The output Claude generates for the turn counts on top of that.